A dedicated account per service is the recommended way to connect tools to Claude Tag, which lets Claude work in Slack channels. For each service, connect an identity you control, such as a `claude@yourcompany.example.com` seat or the service's native service account, and avoid a personal login. The dedicated account keeps the agent's actions separately auditable in each tool's logs, and its access can be revoked without affecting a person.